An IT developer at a commercial bakery chain supports hundreds of employees who use Claude Enterprise for supplier emails and shift notes. She has been asked to put the stored data under a key the company made itself. The chain's keys are in Google Cloud, and she is unsure whether that cloud qualifies or whether her own account can do the job.

Customer-managed encryption keys (CMEK) are the fit: Anthropic encrypts certain data at rest with a key that the customer creates and controls. Claude Enterprise works with keys in Google Cloud KMS, and equally with AWS KMS or Azure Key Vault. Setup belongs to an Owner or Primary Owner, so unless she holds one of those roles, she needs someone who does. CMEK is optional, and the Anthropic account team turns it on for eligible organizations.